A developer-relations lead named Tomás has five volunteer notebooks to review and wants a short set of values to judge them by. He finds one in the cookbook-audit skill of the anthropics/claude-cookbooks repository, which audits Anthropic Cookbook notebooks and lists seven core principles:

1. Practical focus: accomplish specific tasks with working code.
2. Problem-first framing: lead with the problem and the value delivered, not the machinery.
3. Builder's perspective: write from the user's point of view.
4. Agency-building: explain why approaches work, not just how.
5. Transferable knowledge: teach patterns that apply beyond the specific example.
6. Critical thinking: encourage users to question outputs, recognize limitations and make informed choices.
7. Learning contracts: state learning objectives upfront, then map back to them in conclusions.

Tomás holds each notebook against all seven and notes, for instance, any conclusion that never returns to its stated objectives.